A nurse is paid on the first of each month, but her Claude Pro subscription renews on the 27th, when her balance is at its lowest. She searches the settings for a way to move the charge a few days later and finds nothing.

Her search came up empty because there is no direct way to change the billing date of a Claude Pro, Max, or Ultra subscription purchased on the web. A workaround does exist. She can unsubscribe from her current plan and then resubscribe on the date she prefers. Resubscribing establishes a new monthly billing cycle on that date.

In her case, she would unsubscribe from Pro and sign up again on the first or second of the month, and her monthly cycle would then follow that date.